The Claude API, Claude Platform on AWS, and Claude Models on Google Cloud (Anthropic managed) each offer Claude's PDF support with stable availability. No restriction on PDF source type is listed for any of the three, where source type means URL, base64 data, or a Files API `file_id`. The Google managed variant of Claude Models on Google Cloud is a separate case and takes base64 sources only.